A newly hired in-house counsel installs a legal plugin, asks for a license check straight away, and is told to complete a setup interview first. She wonders why nothing was reviewed.

That stop is an instruction in the `oss-review` skill of the `ip-legal` plugin in anthropics/claude-for-legal. Claude is told to begin by loading the practice profile, a file describing the team's practice, at `~/.claude/plugins/config/claude-for-legal/ip-legal/CLAUDE.md`. If placeholders are present, it stops and prompts: "Run `/ip-legal:cold-start-interview` first — I need to learn your practice profile (and OSS policy, if any) before I can review."

She runs that command, which writes the profile, and then repeats her request. If the profile points to an uploaded OSS policy, Claude reads that as well, because the skill treats the policy as the source of truth for the team's accepted, review and banned licenses.